**My coding agent runs test suites through the bash tool and they take minutes. How do I stop it from going silent?**

Move the slow commands into a custom tool. On the Claude API, calls to Anthropic-schema client tools such as bash can't be async, while calls to a custom tool that the request defines can. Define one for the slow work and declare the wait tool, which lets Claude wait for results, beside it in `tools`:

```json
[
  {
    "name": "run_tests",
    "description": "Run the test suite of one package. A run takes minutes.",
    "input_schema": {
      "type": "object",
      "properties": {"package": {"type": "string"}},
      "required": ["package"]
    }
  },
  {"type": "wait_20261101", "name": "wait"}
]
```

When Claude calls `run_tests`, reply right away with `status: "running"`, then send the outcome once the run finishes.